Kenji maintains a dashboard for an internal agent built on the Claude Agent SDK. He wants a counter of how often conversations really got condensed and how big they were beforehand. His first attempt counted every successful run of the `/compact` command, which summarizes older messages, and the numbers came out too high.

The reliable signal is the `compact_boundary` system message. It reports the outcome of compaction and is emitted only when compaction took place, whereas a `success` result can also come back when there was nothing to summarize.

Its `compact_metadata` carries two values Kenji can chart: `pre_tokens`, the token count before compaction, and `trigger`, which reads `manual`, for example, after he sends `/compact`. In TypeScript:

```typescript
if (message.type === "system" && message.subtype === "compact_boundary") {
  console.log(message.compact_metadata.pre_tokens); // e.g. 1842
  console.log(message.compact_metadata.trigger);    // e.g. manual
}
```